**Q: `reply_mode` is null on my Claude Tag channel. Meaning? And can a channel go back to null later?**

Null means that the Slack channel stores no reply mode yet. The reply mode is the setting for how Claude takes part in the channel, and the Anthropic Terraform provider's `anthropic_beta_claude_tag_slack_channel` data source reports it as `settings.reply_mode`.

While the channel stores none, Claude follows the reply mode chosen in Slack, if one was chosen. Otherwise it follows `automatic`.

Going back is not possible: a stored reply mode can be changed but never cleared. Once a channel stores one of `always_awake`, `automatic`, `mention_only` or `thread`, it can move to another mode, but it cannot return to storing none.